A 400 error greets the developer of a crossword clue generator. The plan was to get the hardest-working setting while skipping the model's private deliberation, so the request to Claude Opus 5 combined effort `max` with this:

```text
thinking: {"type": "disabled"}
```

That pairing is invalid. Claude Opus 5 has thinking on by default, and the Claude API lets it be disabled only when effort, the parameter that controls how much the model thinks, is `high` or below. Sending disabled thinking together with `xhigh` or `max` returns a 400 error.

There are two ways to repair the request. The developer can keep `max` or `xhigh` and remove the disabling setting, so thinking stays on. Alternatively, thinking stays disabled and effort drops to `high` or lower.